Marisol is the only lawyer at a logistics company who handles questions about artificial intelligence. Teams send her new ideas to approve, vendor contracts to check, and new rules to compare with company policy, and generic templates ignore how her company actually decides these things.

The AI Governance Plugin (`ai-governance-legal`), in Anthropic's claude-for-legal GitHub repository, is written for this kind of in-house AI governance counsel work. It covers four workflows: use case triage, AI impact assessments, vendor AI review, and regulation-to-policy gap analysis. The plugin is built around a team practice profile, a record of the team's positions that it learns from three kinds of material: the team's AI policy, a reference impact assessment, and its key vendor AI agreements. Marisol supplies her company's versions of those documents, and a lawyer still reviews every draft the plugin produces.